Claude Sonnet 5 (`claude-sonnet-5`) has adaptive thinking turned on by default. Manual extended thinking, the mode in which a request sets a thinking token budget through `budget_tokens`, is removed on this model. It had already been deprecated on Claude Sonnet 4.6. A Claude API request to Claude Sonnet 5 that includes the following setting, where `N` is the budget, returns a 400 error:

```
thinking: {type: "enabled", budget_tokens: N}
```